**Q: We're on the Teams plan. Is there an API for pulling per-person Claude usage and cost into our own reporting?**

There is one, the Claude Enterprise Analytics API, but it's offered only on the Enterprise plan and isn't available on Teams. For Enterprise organizations it returns per-user reports on engagement, usage, and cost across Claude surfaces, Claude Code included.

On Teams, you have other ways to get per-user figures. The spend report, exported from your organization's analytics settings, lists token usage and estimated usage-credit spend per user and per model. You can also configure OpenTelemetry export for per-user token counts and cost estimates.